A freelance developer named Tomás joined a logistics company's organization in the Claude Console to automate shipment summaries. Before writing any code, he asked what his script would be allowed to do once it had a key.

That depends on whose identity the key carries. In the Claude Console, a personal key acts as the user who created it and has the same permissions as that user. A service account key acts as a service account and has the same permissions as that service account.

If Tomás creates a personal key, his script acts as Tomás, with his permissions. If the company gives the script a service account key, it acts as that service account, with the service account's permissions. To know what either key allows, he checks the permissions of the account behind it.